To resume an interrupted answer on Claude Sonnet 5.6, quote where it ended in a user message and ask the model to go on:

```text
Your previous response was interrupted and ended with `[previous_response]`. Continue from where you left off.
```

Reminders about context likewise belong in the user turn. Both moves are needed because the Claude API returns a 400 error on Claude Sonnet 5.6 for a caller-written final assistant turn, known as prefill.